An advisor to a family trust sees one private fund valued at the end of March in one system and the end of June in another. He expects to be asked which to believe.

The alts-brief skill in Anthropic's Claude for Financial Advisors plugin treats different as-of dates as lag, not conflict. Alts NAVs (net asset values) are marked on each platform's own schedule, so one platform is often a quarter behind another. The skill tells Claude to count the fund once in every total and flag, use the latest-dated figure, and say which was used. The older figure is shown with its platform and date but feeds no total or flag, including the stale as-of flag. The advisor is not asked to choose or confirm. Lag never explains figures orders of magnitude apart, whatever their dates; those fall under the plugin's Magnitude-Conflict Convention.